On his first day with a fitness startup, a contractor is asked to put live workout classes inside the company's app using Zoom. Before writing anything, he wants a list of what he must have in hand.

For Zoom Video SDK, the list is short. The authorization reference in the partner-built Zoom plugin for Claude names two prerequisites. The first is a Video SDK Key and Secret, obtained from the Zoom Marketplace at https://marketplace.zoom.us/, where sign-in is required. The second is server-side code to generate signatures.

Both are needed because Video SDK admits users with JWT (JSON Web Token) signatures. The key goes into the token as the `app_key` claim, and the secret signs it. Signing must happen on a server so the secret stays protected, which means the startup needs backend code as well as the app itself.